PDF, DOCX, XLSX and PPTX extraction with OCR included comes from liteparse, the npm package `@llamaindex/liteparse` that supplies the `lit` bin, while RTF extraction comes from the rtf-to-text package. Both dependencies arrive through a single command, `bun install`, run once inside the skill directory. That command is the setup step for doc-extract, the shared text-extraction skill in Anthropic's Claude for Healthcare plugin.